`supportedAgents()` is a method on the Query interface of the Claude Agent SDK for TypeScript that shows the available subagents. Version 0.2.63 added it. A related change came in version 0.2.70, which made `AgentToolInput.subagent_type` optional. When `subagent_type` is omitted from the Agent tool's input, the default is the `general-purpose` agent.